An astronomy club's bot keeps every chat in one global list, so a member asking about telescope lenses gets history from someone else's meteor question.

The Claude Messages API is stateless, and unless a message thread is used, the application holds each history and resends it. A small `ConversationManager` class, written in the application on top of the Anthropic Python SDK, gives each chat its own list:

```python
import anthropic

class ConversationManager:
    def __init__(self, client: anthropic.Anthropic, model: str, system: str = None):
        self.client = client
        self.model = model
        self.system = system
        self.messages = []

client = anthropic.Anthropic()
lens_chat = ConversationManager(
    client=client, model="claude-opus-5-6", system="You help amateur astronomers."
)
meteor_chat = ConversationManager(
    client=client, model="claude-opus-5-6", system="You help amateur astronomers."
)
```

The constructor requires a client and a model name, while the system prompt is optional and defaults to `None`. Each instance begins with an empty `self.messages`, where its turns accumulate.